An operations lead has the morning numbers produced overnight, when nobody is at a desk. Some parts are spelled one way in the production plan and another way in the output export, and she wonders what happens when there is no one awake to confirm that they are the same part.

In the Claude for Manufacturing plugin, the daily-production-report skill normally shows such a match as provisional and asks for a yes on each normalization, the rule that maps one spelling to the other, such as `4471B` → `PN-4471-B`. An unattended run cannot ask. It therefore carries the same provisional output-against-plan table and lists the normalizations as "proposed, awaiting approval." The operations lead finds the variances on the page in the morning, still labelled provisional, with the pending normalizations listed for her to review.